Bid packages at a commercial roofing contractor run to hundreds of pages, and the estimating app must read them and write long scope documents back. The app is built on Claude Sonnet 4.6, and its developer wants to know what carries over to the newer Sonnet and what gets left behind.

Claude Sonnet 5 (`claude-sonnet-5`) was released on June 30, 2026 as the next generation of the Sonnet family. It supported a 1M token context window, which bounds how much material a request can hold, and up to 128k output tokens, which bounds the length of a written scope. Its tools and platform features matched those of Claude Sonnet 4.6, with a single gap: Priority Tier was not available on Claude Sonnet 5. If the estimating app's traffic relies on Priority Tier, that dependency has to be settled before the model ID changes.